Priya runs customer support operations, and every Monday she types the same request into a Slack channel: summarize last week's escalations. She wants it to happen without her, but she worries an automated version would lose the access her typed request gets.

Claude Tag, which is Claude working inside a team's Slack channels, covers this with a routine. A session starts the same way whether a person or a schedule triggers it. When Priya tags `@Claude`, the task runs in that thread's session, and the sandbox (the cloud computer doing the work) is released once the work finishes. A routine runs that same loop on a schedule, a channel watch, or a repository event, using the channel's connections. Her recurring digest therefore gets the same access in that channel that her typed Monday request has now.